Claude's US-only inference multiplier of 1.1x, which covers Claude 4.6 and later models, depends on the platform that serves the request.

- It is charged on the first-party Claude API, Claude Platform on AWS and Claude Models on Google Cloud (Anthropic managed).
- Amazon Bedrock and Claude Models on Google Cloud (Google managed) are partner-operated, and their regional pricing is independent of this multiplier.
- On Claude in Microsoft Foundry, it applies to deployments of the US Data Zone Standard type.